Tasklet's architecture rests on a deliberate choice to let the model reason through a workflow instead of constraining it with predefined logic. Andrew Lee, Tasklet's CEO and a co-founder of Firebase, framed it as a question: “What if the workflow goes away and you just let the agent reason about what to do?” He said the earlier argument against this was that models weren't smart enough for it to be reliable, adding, “But the models are smart enough now.” Tasklet's product ran on Claude Sonnet 4.6 and Claude Opus 4.6 at the time of Anthropic's case study.